A recipe app opens a chat whenever a cook taps "Help me with this dish." The developer wants later questions to travel without the earlier history and wonders what must change in the opening call.

Very little changes. With message threads (a Messages API beta that briefly holds a conversation on the server), the first request is the normal one: the full conversation, `system`, and `tools` if the app has any. The additions are `"thread": {"type": "create"}` and the beta header. In the Python SDK:

```python
client = anthropic.Anthropic()

first = client.beta.messages.create(
    model="claude-opus-5-6",
    max_tokens=1024,
    system="You are a cooking helper. Keep replies short.",
    messages=[{"role": "user", "content": "My risotto is too thick."}],
    thread={"type": "create"},
    betas=["message-threads-2026-08-12"],
)
```

The API stores the conversation, Claude's reply included, under the response `id`. The app saves `first.id`, because the next turn refers to it.